Before asking your identity provider for a token to use against `auth.claude.com`, open your app's **Client authentication** tab and note the **Expected audience**. The short-lived JSON Web Token (JWT) that the provider issues needs that same value in its `aud` claim. Sign in with Claude, which is in beta on Claude Platform, calls this JWT the client assertion.